While chasing an odd interface behavior, Carmen restarts Claude Code with `--safe-mode` to rule out customizations. The `/diff` pane still behaves exactly as before, and she wonders whether the flag failed.

It worked as designed. Mods are plugins whose event handlers run inside Claude Code, and they come in two groups: the ones you install and the ones built into Claude Code. The settings and flags that stop installed mods, such as `disableAllHooks`, `--bare`, and `--safe-mode`, don't stop built-in mods. Most built-in mods are turned off by disabling them in `/plugin`. Carmen runs `/plugin`, opens the **Built-in** tab (the **Installed** tab before v2.1.333), finds `cc-plugin-diff`, and disables it. One built-in mod she can't turn off is `cc-plugin-sec-default`, the guard for what an organization manages.